**New-style elicitation: no assumption of a shared process**

New-style elicitation, introduced by Model Context Protocol (MCP) proposal SEP-2322 (created 2026-02-03), spreads a request for more information across two tool calls. The original call ends with the server asking for input, and a retry carries the client's `inputResponses`. Tool code cannot assume that the same process handles both calls. SEP-2322 states that, going forward, examples and SDKs need to support this style. The proposal is Final and historical, so later changes are found in the current MCP specification.